Streaming thinking summaries, the feature that shows a summary of Claude's reasoning as it arrives and then the answer, has stable status on seven platforms. They are the Claude API, Amazon Bedrock, Amazon Bedrock (bedrock-runtime), Claude Platform on AWS, Claude Models on Google Cloud (Anthropic managed), Claude Models on Google Cloud (Google managed), and Microsoft Foundry.